A systems architect at a publishing house likes to understand how stored data is locked and who has touched it. His organization is turning on retention to use a Mythos-class Claude model, and he asks what extra controls exist and where the design is explained.

Anthropic's policy for covered models (Mythos-class models and similarly capable future models that it designates), effective June 9, 2026, retains prompts and outputs for 30 days. Eligible organizations have the option to add two controls on top: customer-managed encryption keys and access transparency audit logs. These options are offered to eligible organizations only, so he should not assume that his has them. For the reasoning behind the design, he can read the technical white paper in the Anthropic Trust Center, which describes the threat model for retained data and the associated privacy controls.